Claude Code can be integrated with any remote MCP server, according to Anthropic's announcement of June 18, 2025. A remote MCP server is one that a vendor maintains and that exposes tools and resources for Claude Code to access. In the same announcement Anthropic said that the ecosystem of such servers was growing, which in its words meant that "new capabilities are constantly coming online."